**Nothing recorded until asked, nothing retained afterward**

Ask a freshly installed self-hosted Claude Managed Agents server for past traces or metrics and there are none: it hasn't recorded any, and it wouldn't store them if it had. Log files aren't kept by the server either. Retention of all three belongs to the systems downstream, namely your log pipeline, collector, and tracing backend. A Prometheus endpoint is one way to expose metrics. To begin recording traces and metrics and send them solely to destinations that you pick, use the standard OpenTelemetry environment variables.